The Alpha Vantage MCP Server provides analytics over rolling windows and over fixed windows, measuring volatility, correlation and performance metrics. Two of its tools are named `ANALYTICS_SLIDING_WINDOW` and `ANALYTICS_FIXED_WINDOW`. Its Claude marketplace listing describes these analytics, together with the server's technical indicators, as "ideal for backtesting and building trading strategies."